Does Claude still have last turn's reasoning in view when a couple returns with another seating question? The developer of a wedding planning assistant wants to know before picking a model, and would like to control the answer without rewriting the stored chat history by hand.

On the Claude API, the answer depends on the model. Thinking blocks are the parts of an assistant turn that hold Claude's reasoning. Some models, such as Claude Sonnet 4.6, keep earlier turns' thinking blocks in the context window by default, where they count like any other input tokens. Others, such as Claude Haiku 4.5, have them stripped automatically when the blocks are passed back.

Neither default is final. Thinking block clearing overrides it in either direction, so the developer can drop old reasoning on a model that keeps it, or retain it on a model that strips it.